**Q: My understanding is that if we want Claude Code traffic to go through a gateway, we have to deploy Anthropic's Claude apps gateway. We already run a different one. Do we have to switch?**

No. The Claude apps gateway, which is Anthropic's self-hosted gateway, is one option. Your organization can instead put Claude Code behind an existing or third-party LLM gateway that it runs itself. The gateway must expose at least one of three API formats: Anthropic Messages (selected with `ANTHROPIC_BASE_URL`), Amazon Bedrock InvokeModel (`ANTHROPIC_BEDROCK_BASE_URL` with `CLAUDE_CODE_USE_BEDROCK=1`), or Google Cloud's Agent Platform rawPredict (`ANTHROPIC_VERTEX_BASE_URL` with `CLAUDE_CODE_USE_VERTEX=1`). It must also forward the headers and body fields that its format requires, because some Claude Code features stop working when those are stripped. Before rolling out, check how an organization-run gateway interacts with claude.ai subscriptions.